Linked billing (beta) lets Anthropic bill a platform's customers directly through their linked Claude Console organizations. It covers two endpoints, `/v1/messages` and `/v1/chat/completions`, and on each request the platform chooses who pays: the customer or the platform. The Message Batches API and Claude Managed Agents aren't covered yet. When only some features bill the customer, the platform should say which ones, and it shouldn't state that all Claude usage is billed to the customer's organization unless that is true.